Cloud scheduled tasks are a Claude Code feature that was formerly named routines. Despite the old name, they are separate from Claude Tag routines, the scheduled or run-once tasks Claude runs on its own in Slack. The two differ in whose identity they use. A cloud scheduled task runs under an individual user's account. A Claude Tag routine runs under the agent identity, meaning the service accounts Claude acts with: the Claude app in Slack, the Claude GitHub App on code, and credentials an admin provisions for other tools.